A C# developer building an automated test-writing agent on Claude Sonnet 5.5 sized the output limit by measuring typical replies. The agent never displays the model's reasoning, so the developer counted only the visible text, and now long runs come up short.

On Claude Sonnet 5.5, thinking counts toward `max_tokens` even when the thinking content isn't returned. The limit therefore needs room for two things, the thinking and the reply, and a number based on visible text alone leaves out the first.

The field's name depends on the SDK language. It is `MaxTokens` in C# and Go, and `maxTokens` in Java and PHP.

For agentic coding like this test writer, set the limit to 128,000, which is the maximum for Claude Sonnet 5.5, and stream the response.